**What does "solve, don't defer" mean for a Python script in an Agent Skill?**

It means the bundled script handles error conditions itself instead of failing and leaving Claude to figure out what happened. A function whose whole body is `return open(path).read()` defers. This version solves:

```python
def process_file(path):
    try:
        with open(path) as f:
            return f.read()
    except FileNotFoundError:
        print(f"File {path} not found, creating default")
        with open(path, "w") as f:
            f.write("")
        return ""
    except PermissionError:
        print(f"Cannot access {path}, using default")
        return ""
```

On `FileNotFoundError`, the function prints a message, creates the file with default content and returns `""`. On `PermissionError`, it prints a message and returns a default. Either way, the script carries on explicitly and reports what it did.